**Q: After the S&P Global earnings preview skill has pulled all its data, does it go straight to writing the report?**

No. The `earnings-preview-single` skill, part of the S&P Global partner-built plugin in Anthropic's financial-services GitHub repository, has a mandatory step in between: Phase 6, "Verification & Calculations", marked "DO NOT SKIP". The skill tells Claude to read every intermediate file back from `/tmp/earnings-preview/` with bash `cat` commands, such as `cat /tmp/earnings-preview/financials.csv`, and to perform its calculations from that clean data. The stated purpose is data integrity: the work rests on the saved files rather than on conversation context, which may have been compressed by then. The HTML report is generated afterward, in Phase 7.